**In my Ruby code, comparing a Claude API error's `type` to a string never matches. Also, which general classes cover timeouts and dropped streams?**

The comparison fails because, in Anthropic's Ruby SDK, an error's `type` and `error_code` are symbols. Compare them against symbols.

For general handling, `Anthropic::Errors` gives you four classes. `APIStatusError` matches any error response and any error event in a stream. `APITimeoutError` means a client timeout: the SDK stopped waiting. `APIConnectionError` takes in every connection failure, including those timeouts and connections that drop in mid-stream. `APIError` catches all of them.

```ruby
begin
  # Claude API call
rescue Anthropic::Errors::APITimeoutError
  # client timeout
rescue Anthropic::Errors::APIConnectionError
  # other connection failures
rescue Anthropic::Errors::APIStatusError => e
  puts e.type
end
```

Keep `APITimeoutError` above `APIConnectionError`, which would otherwise catch it.